**No credentials file configured for Vertex in Claude Desktop on 3P. SSH Code sessions: which creds?**

With `inferenceVertexCredentialsFile` unset, Code sessions over SSH to a Linux or macOS host use the file that this command leaves on that host:

```
gcloud auth application-default login
```

The file that counts is the one on the remote machine, so the command has to have been run there. `inferenceVertexCredentialsFile` is the Vertex key, labeled "GCP credentials file path" in the app, that would otherwise hold the full path to a service-account JSON file. Leaving it empty means Claude Desktop on 3P uses Application Default Credentials.